**A skill I enabled in admin settings isn't showing up for @Claude. What do I run?**

With the claude-tag-troubleshoot plugin for Claude Code, run this command in the session:

```
/claude-tag-troubleshoot:debug-plugins
```

The short form does the same thing:

```
/debug-plugins
```

Either one runs the plugin's `debug-plugins` skill against the current session and reports its findings with specific fixes. That skill is an in-container diagnostic that checks mount directories, the launch command and startup logs to establish which configured plugins and skills loaded for @Claude, which failed, and the reason for each failure.